The OpenShell 0.1.2 prover, as used by agentpolicy in the openshell-policy quickstart (anthropics/claude-quickstarts), decides rules with `protocol: rest`, `enforcement: enforce` and either an `access` preset or `rules` with method and path. It also decides rules with no protocol or `protocol: tcp` (host, port and binary only), though such a rule inside a REST ceiling rule exceeds it. agentpolicy follows these answers. An exact host under a wildcard-host ceiling rule gets `exceeds_boundary` and is rejected, so ceilings should use exact hosts. `tests/test_real_prover.py` pins the answers, and CI runs it.